Owen wrote the small web service that returns each employee's Claude Desktop settings at a publishing house. He added two things to its JSON response, a request header for future fetches and a flag to stop approval prompts, and neither had any effect.

His service is a bootstrap server for Claude Desktop on a third-party (3P) deployment, and the keys he returned cannot arrive that way. `bootstrapHeaders` (static headers for the bootstrap fetch), `bootstrapHeadersHelper` (an executable that prints such headers) and `trustBootstrapDelivery` (skips the consent prompt for bootstrap-delivered settings) are all labeled "MDM only". Claude Desktop ignores them in a bootstrap server's response.

Owen moves them to an MDM (device management) profile or the local configuration file on each device. The Enterprise Admin Console is no alternative, because all three keys are not available there. The two header keys need version 1.32885.1, and `trustBootstrapDelivery` needs 1.26832.0.